Prompt caching on the Claude API is sensitive to the response format of a conversation. JSON outputs, the structured outputs feature that makes Claude reply in schema-following JSON, are configured in `output_config.format`, and changing that field invalidates any prompt cache for the conversation thread. A thread that depends on its cache avoids this particular invalidation by keeping the format the same from one request to the next.